Letting the people who use a product toggle Claude's tools on and off, or reword its system prompt, hands them choices that Anthropic's guardrails keep with the builder. Both abilities have to be withheld from end customers, including as optional settings. The restriction is part of "write every instruction yourself," an instruction-limiting guardrail for non-promptable offerings, the Claude Platform class for products that enforce their own limits.